Nadia is building an internal tool that posts requests through her company's Claude apps gateway. After a refactor, some calls fail with a `400`, and she can't tell whether she has lost access or broken the payload.

The message text identifies a malformed `model` value, which the gateway rejects itself with a `400` and one of two messages:

- `model is required` means the value is missing or empty. This message needs gateway v2.1.228 or later.
- `model must be a string` means the value has some other type. This message needs gateway v2.1.221 or later.

Her logs show `model must be a string`, so the problem is in her code: the refactor passed an object where the model ID belongs. She restores a plain string such as `claude-sonnet-4-6`.